# Test plan: a Python wrapper for mid-session guidance

**Under test.** The function below sends a `system.message` event to a Claude Managed Agents (beta) session through the Python SDK. The product team will call it to switch the agent's persona, revise its constraints, or supply context fetched at runtime. The test agent must use a primary model that supports `system.message`.

```python
def send_guidance(client, session_id, lines):
    if not 1 <= len(lines) <= 1000:
        raise ValueError("content needs 1 to 1,000 text items")
    client.beta.sessions.events.send(
        session_id,
        events=[
            {
                "type": "system.message",
                "content": [{"type": "text", "text": line} for line in lines],
            },
        ],
    )
```

**Case 1: list size.** The event's `content` accepts 1 to 1,000 text items. An empty list and a list of 1,001 lines should both raise before any request goes out.

**Case 2: payload shape.** With a mocked client, confirm that the event type is `system.message` and that each line becomes an item with `"type": "text"`.

**Case 3: naming and docs.** The docstring must not say that the function replaces the system prompt. That prompt comes from the `system` field on the agent definition. The server adds this event's content to the session's system context as a `role: "system"` turn and keeps the prompt.

**Case 4: failure output.** When a live test fails, print the session's full event history so the sequence can be read afterward:

```python
events = client.beta.sessions.events.list(session_id)
for event in events.data:
    print(f"[{event.type}] {event.processed_at}")
```

The output shows one line per event in `events.data`, with its type and `processed_at` value.